Plugin namespacing in Claude Code reserves the colon character. To respect that reservation, version 2.1.218 (July 22, 2026) began refusing certain names in the markdown files that define agents. An author whose agent was turned away after the update could check its name for a colon, since any agent name containing `:` was rejected.